**How to page through an organization's External Storage with curl**

List External Storage is a beta endpoint of the Claude API that returns an organization's External Storage one page at a time, starting from the most recent. These steps collect every record.

1. Request the first page. The call is a `GET` to `/v1/organizations/external_storage`, authenticated with a Bearer API key:

```bash
curl https://api.anthropic.com/v1/organizations/external_storage \
    -H 'anthropic-version: 2026-10-21' \
    -H 'anthropic-beta: efs-2026-10-01' \
    -H "Authorization: Bearer $ANTHROPIC_API_KEY"
```

2. Choose a page size if the default does not suit you. With no `limit` query parameter, the page size is 20. Any value from 1 through 1000 is allowed, so `?limit=1000` requests the largest page available.

3. Read the two fields of the response. The records sit in `data`, an array of `BetaExternalStorage` objects. The other field, `next_page`, is a string or null.

4. When `next_page` is a string, send it back as the `page` query parameter. The value is an opaque cursor, meaning a token that you pass along unchanged without interpreting it. Here `$NEXT_PAGE` holds the value from the previous response:

```bash
curl -G https://api.anthropic.com/v1/organizations/external_storage \
    --data-urlencode "limit=1000" \
    --data-urlencode "page=$NEXT_PAGE" \
    -H 'anthropic-version: 2026-10-21' \
    -H 'anthropic-beta: efs-2026-10-01' \
    -H "Authorization: Bearer $ANTHROPIC_API_KEY"
```

5. Repeat step 4 with each new cursor. A null `next_page` signals that no more results remain, and the loop ends there.